A network engineer hosts an internal copy of the model catalog and wants the company's Claude Desktop installs to read from it rather than contact Anthropic for it. The company manages Claude Desktop 3P through the Enterprise Admin Console, Anthropic's hosted configuration site.

The console doesn't allow this. In Claude Desktop 20.10192.0 or later, an app managed from the console fetches the model catalog from Anthropic, and administrators can't turn the fetch off or use a mirror. The console can't hold `modelCatalogEnabled` or `modelCatalogUrl`.

Older installs behave differently: before Claude Desktop 20.10192.0, a console-managed app never fetches the catalog. In a fleet with mixed versions, he should expect the fetch only from devices on 20.10192.0 or later.